**What a Claude billing address should represent**

A Claude account's billing address should be the primary place of business that receives the product. The choice matters because this address determines how taxes are calculated on Claude purchases. On plans where the address is copied from the payment method, a customer whose primary business location is somewhere else can contact Anthropic's Support team with verifying documentation to request a different billing address.